**`modelCatalogEnabled` in Claude Desktop on 3P**

`modelCatalogEnabled` ("Model catalog metadata") is a boolean managed-configuration key for Claude Desktop on 3P (third-party), available since version 2.110.0 and not available in the Admin Console. It is on unless set to `false`. While on, the app fetches Anthropic's signed model catalog, which supplies model picker names, descriptions and effort options, from `downloads.claude.ai`, or from `modelCatalogUrl` if that is set. While off, the app makes no catalog request and uses only its bundled copy, so a newer model may show no effort options until the app is updated.

```json
{"modelCatalogEnabled": false}
```